Anyone auditing the support-desk example in anthropics/single-agent-loop-kit should finish that audit before reading the example's second recorded run, since the run's plan reveals the verdicts. The warning comes from the run's own README. What the record shows is real: a newly run baseline and a variant that calls the `diagnostics` subagent as a tool. The repository keeps it next to the first example run, under `examples/support-desk/example-run/as-tool/`.